**Q: Inline MCP servers in my repo's `.claude/agents/` files always just loaded in Claude Code. Now they don't. I trusted the parent directory long ago, so what changed?**

Before v2.1.238, Claude Code loaded those servers without a trust check. Now an inline MCP server in an agent file from your project's `.claude/agents/` directory, or from the `.claude/agents/` of a directory added with `--add-dir`, loads only after you trust the folder the agent file came from. Trust granted to a parent folder doesn't satisfy this. Neither does the automatic trust that a `-p` or SDK session gets for hooks in settings files. Trust the project folder that the agent file came from, and its inline servers can load.